A volunteer-rota site in PHP needs only two messages when Claude fails: "the service refused the request" and "we couldn't reach the service." Listing a dozen exception classes is more than it needs.

The Claude API PHP SDK has broad classes in `Anthropic\Core\Exceptions`. `APIStatusException` catches every error response and an error event in a stream. For a status with no class, such as 402, compare its `status`. `APIConnectionException` catches a connection failure before a response arrives, or a client timeout.

```php
try {
    // Claude API call
} catch (APIStatusException $e) {
    if ($e->status === 402) { /* billing issue */ }
} catch (APIConnectionException $e) {
    // no connection, or timeout
}
```

`APIException` catches all of these but not a dropped stream. A mid-stream drop raises the HTTP client's own exception or none.